# A conversation at the desk: Claude and the missing delivery date

Priya had built a Claude API tool that answered questions about supplier proposals. One answer gave a delivery date that she could not find in the proposal.

"That may be a hallucination," said Tomás, "which is output that's factually wrong or doesn't match the context. Does your prompt let Claude admit that it doesn't know?"

It didn't. Tomás explained that explicit permission to express uncertainty is a basic technique and can drastically reduce false information. He suggested spelling out the words Claude should use, and typed:

```text
If you're unsure about any aspect or if the proposal lacks necessary
information, say "I don't have enough information to confidently
assess this."
```

"How would I spot other shaky answers?" Priya asked.

"Try best-of-N verification. Give Claude the identical prompt multiple times and compare what comes back. If one run says March and another says May, the inconsistency could point to a hallucination."

"And if I want to see how it reached a bad answer?"

"That's chain-of-thought verification. Use the thinking feature with `display: "summarized"`. When an answer looks wrong, read the summarized reasoning in the `thinking` blocks. Doing so can reveal faulty logic or assumptions."

Priya asked whether the three techniques together would let her stop checking dates by hand.

"They reduce hallucinations significantly, but they don't eliminate them," Tomás said. "Always validate critical information, especially for a high-stakes decision. Confirm the date in the proposal itself before anyone signs with that supplier."